**Q: `data_controls` endpoints on the Claude API: which credential?**

An access token. These requests set the encryption keys or buckets for Claude Models on Google Cloud (Google managed), and the required scope depends on the path:

- `POST /v1/organizations/providers/google/projects/{project_number}/data_controls` uses `org:admin`.
- `POST /v1/user_profiles/{user_profile_id}/providers/google/data_controls` uses `user:developer` or `workspace:developer` instead.

No setting opens them to a Console Admin API key, which isn't attached to a user or service account. If your tool can only hold an API key, an admin of the Claude Console organization must turn on **Allow API keys to perform sensitive actions**, and the tool must use a personal key or service account key scoped to the organization. That exception also extends sensitive actions to anyone who gets hold of a leaked key.